A school district's technology coordinator is writing to Anthropic support about a connector that won't connect staff automatically. Her draft has screenshots, approximate times and three paragraphs of description, yet nothing that pins down the single request that went wrong.

Claude's Compliance API supplies a reference for that purpose. Two activities in `GET /v1/compliance/activities` cover enterprise managed authorization (auto-connect) for MCP servers: `mcp_server_managed_auth_issuer_registered`, for an administrator's request that an authorization server trust an identity issuer, and `mcp_server_managed_auth_token_exchanged`, for a user's attempt to obtain an access token. Both include `correlation_id`, an identifier that customers can quote when contacting Anthropic support about that request or exchange.

She finds the failing activity and pastes its `correlation_id` into the ticket. The value is opaque, so there is nothing in it to decode, and because it is optional, some activities may lack it.